An ecologist wants to plan a study methodically but does not know what order the steps go in, or whether she must complete all of them when she only needs ways to pivot.

The scientific-problem-selection skill in Anthropic's Bio-Research plugin (knowledge-work-plugins GitHub repository) lays out a workflow from Skill 1 to Skill 9. Skill 1 generates the idea, Skill 2 evaluates feasibility, and Skill 3 defines success metrics. Skill 4 determines flexibility, Skill 5 plans execution and evaluation, and Skill 6 prepares for failure modes. Skill 7 provides pivot strategies, Skill 8 synthesizes everything into a coherent plan, and Skill 9 orchestrates the complete workflow. She does not have to follow the whole chain. Under the flexibility principle, the nine skills work independently, sequentially or iteratively, so she can use Skill 7 alone.